**What would make the one-parameter compaction the wrong choice?**

*The token-trigger version on the Claude API looks so easy that I want to know when it bites.*

Three requirements point away from compaction at a token threshold and toward compaction on demand. Both are beta features that replace older turns with a summary Claude writes.

- **Timing:** your application must control when compaction occurs. With the threshold kind, the API decides when input tokens reach your trigger.
- **No pauses:** the conversation can't wait while a summary is written. Only on-demand compaction runs in the background.
- **Thinking:** you must keep recent turns together with their thinking. On models with preserved thinking, on-demand compaction allows this under specific conditions, and threshold compaction does not.

Any one of these is a reason to choose on demand.